**Handing off work that Claude Code can finish without steering**

Delegating a coding task and coming back to a finished pull request works best when Claude has no need for direction along the way. Cloud sessions in Claude Code, which run on cloud infrastructure rather than on the user's machine, are asynchronous: the user assigns the work, leaves, and reviews the result later. To suit that workflow, the request should mark where the job begins and ends, for example by naming the three services that an 800-line class should be split into. Anthropic's advice is to scope each cloud task with clear boundaries.